Workspace keys (legacy) have no linked identity, so Claude's Usage and Cost Analytics API (beta) reports the key itself as the `actor`, the dimension for who a request is attributed to. The key's ID also appears in `api_key_id`. Personal keys and service account keys are handled differently because they act as the identity they're linked to: `actor` shows that user or service account, and `api_key_id` shows which key was used.